**Q: On Microsoft Foundry our main Claude deployment is a `-fast` one. For refusals, could I fall back to the same model minus the suffix, or to another model's `-fast` deployment?**

A: Neither option fits. On Microsoft Foundry, fast mode has its own model IDs, and each fallback should meet two conditions: it names a deployment of a different model, and it has no `-fast`. The same model without the suffix fails the first condition, and another model's `-fast` deployment fails the second.

Pick a deployment of another Claude model, without `-fast`, for every fallback in your list. This applies whether the SDK's refusal fallback middleware performs the retry (client-side fallback) or your own code detects the refusal and resends the request.